# What the Claude Code auto mode classifier knows when it decides

The classifier is the model that reviews actions in Claude Code auto mode instead of you. Its evidence comes from several places.

**The session.** In the classifier requests Claude Code makes itself, the inputs include user messages, the content of your CLAUDE.md, and tool calls. Some read-only lookups, file reads among them, are left out.

**Repository state.** Ahead of a command that would throw away uncommitted work, for instance `rm -rf` or `git reset --hard`, Claude Code can run `git status` on its own and show the classifier whether staged, modified, or untracked work is present. Untracked files are reported even in a repository configured with `status.showUntrackedFiles=no`. Sessions under server-side classifier review can see `git reset --hard` blocked although the tree is clean. Once that happens, the classifier can see the clean status and let Claude's retry through.

**Your annotations.** A PostToolUse hook can attach a `classifierContext` field to a call's result. The classifier reads the field as context provided by the application. Support starts with Claude Code v2.1.236.

**A different layer for tool results.** Suspicious content arriving in tool results is handled by a separate server-side probe, which scans the results and flags such content before Claude reads it.

**Finished subagent work.** For subagents other than agent team teammates, the classifier also reviews the completed work and final report before the parent session reads the report. The outcome shows up in the delivered text:

| Review outcome | What the parent receives |
| :- | :- |
| Classifier flags the work or report | The report, prepended with a security warning |
| A separate API safety check refuses the review | The report, prepended with a security warning |
| Classifier unavailable | The report, with a note to verify the work before acting on it |